A brand strategist has started a search across her client's tools and is waiting. She would like to know what is happening in the meantime and whether every file found gets read in depth.

The Brand Voice plugin's discover-brand agent runs a four-phase discovery algorithm autonomously. Phase one, Broad Discovery, runs parallel searches across platforms. Phase two, Source Triage, categorizes and ranks the sources. In phase three, Deep Fetch, the agent retrieves and extracts from the top sources. Phase four, Discovery Report, delivers structured output with open questions. That order answers her second question: ranking comes before retrieval, and Deep Fetch is applied to the top sources. The agent is launched by the plugin's discover-brand skill, which presents the report when the agent returns.